Microsoft Graph extension attributes are the means by which per-user config for the Claude Office add-in gets written during setup. The same setup produces a customized manifest for the add-in and includes a walkthrough of Azure admin consent. All three pieces, the manifest, the consent walkthrough and the per-user config, come from Claude for Microsoft 365 Install, a plugin in the Claude marketplace on claude.com.